When a regulation changes, an organization with written policies has two questions to answer: which of those policies are affected, and how far each one sits from the new requirement. Anthropic's anthropics/claude-for-legal repository on GitHub addresses both with a skill that measures the distance between "what the reg now requires" and "what the policy says" across an indexed policy library. That skill is `/policy-diff`, part of the Regulatory Counsel plugin (regulatory-legal).